**Range and ordering of `GET /v1/organizations/tunnels` results**

`GET /v1/organizations/tunnels`, the beta List Tunnels endpoint of the Anthropic Admin API, returns MCP tunnels from across the caller's organization and sorts them by creation time, newest first. A `workspace_id` query parameter narrows the results to one Workspace, and archived tunnels are left out unless `include_archived` is set. The endpoint is deprecated, superseded by `/v1/tunnels` on the Claude API, and will be removed after a migration window.